The night before a stakeholder review, Jonas has a checkout screen that feels off, and no other designer is around to look at it. He wants organized feedback.

The `/critique` command in Anthropic's Design plugin (from anthropics/knowledge-work-plugins) is made for this. He types:

```
/critique
```

Then he shares the design in one of three ways: a Figma link, a screenshot or a written description. The command returns structured feedback on four points, which are usability, visual hierarchy, consistency and accessibility.

A screenshot or description is enough, since the command works without any integrations. If Jonas connects the Figma MCP, the connector that links the plugin to Figma, it can pull designs directly.